An application that calls the Messages API and also works with Managed Agents may want client-side OpenTelemetry spans for both kinds of traffic. Three platforms offer that pairing. One is the Claude API, another is Claude Platform on AWS, and the third is the Anthropic managed version of Claude Models on Google Cloud. Any Claude model qualifies there, and the feature to set up is OpenTelemetry tracing in the Anthropic SDK.